**My computer use agent runs for hundreds of turns. Can I just delete old screenshots?**

That depends on the model. You do need to shorten the history: every screenshot contributes roughly 1,000–1,800 input tokens, and the Claude API limits both the number of images and the size of a request. Act before the loop reaches those limits.

If your model has preserved thinking, use on-demand compaction, which is a beta feature. Avoid pruning there, meaning the removal of older screenshots, because taking a screenshot out invalidates the thinking blocks that follow it in the history.

On other models, pruning older screenshots is the recommended approach. Check whether your model has preserved thinking first, and choose compaction or pruning from that.